**Q: Claude apps gateway: how many Postgres connections does it open, and is that number total or per instance?**

It's per replica. The pool size comes from `store.max_connections` in `gateway.yaml`, which defaults to `5`, and each gateway replica gets a pool of that size.

The default may need raising once spend limits are on. With spend limits enabled, the gateway performs a few database operations for every inference request, so for a dedicated database under load you should raise the value. Keep it within what the gateway's "Size the connection pool" guidance allows.

```yaml
store:
  postgres_url: ${POSTGRES_URL}
  max_connections: 5   # default; per replica
```